Policy drift can be found through a weekly sweep in AI Governance Legal, a Claude marketplace plugin. That sweep covers three kinds of material: saved AIAs (AI impact assessments), triage results and vendor reviews. A user can alternatively ask directly about a proposed new AI practice. Both routes serve to keep the AI policy current with practice, and both belong to the skill called policy-monitor.